A workshop facilitator wants different rules at different moments: only she presents during the introduction, participants take turns during reviews, and everyone may show their screen in the open session. Her app runs on the Zoom Video SDK for Web.

These rules are share privileges. `stream.getSharePrivilege()` reads the current one. Changing it takes `stream.setSharePrivilege(...)`, which only the host can do, with a value from the `SharePrivilege` enum in `@zoom/videosdk`:

```javascript
import { SharePrivilege } from '@zoom/videosdk';

const privilege = stream.getSharePrivilege();

await stream.setSharePrivilege(SharePrivilege.Unlocked);     // Anyone can share
await stream.setSharePrivilege(SharePrivilege.Locked);       // Only host can share
await stream.setSharePrivilege(SharePrivilege.OneParticipant); // One at a time
```

`Locked` suits her introduction because it reserves sharing for the host. `OneParticipant` fits the reviews, with a single sharer at a time, and `Unlocked` opens sharing to anyone. She must be the host for any of these changes.